**Cache lifetime fields on `ModelUsage`**

`cacheCreationEphemeral5mInputTokens` and `cacheCreationEphemeral1hInputTokens` are fields of `ModelUsage` in the Claude Agent SDK for TypeScript, added in version 0.3.311. They split `cacheCreationInputTokens` by cache lifetime, one field for the `5m` lifetime and one for the `1h` lifetime. Here `usage` stands for a `ModelUsage` value:

```ts
usage.cacheCreationEphemeral5mInputTokens
usage.cacheCreationEphemeral1hInputTokens
```